**How do I start my theme's background noise from mod code when a long task begins?**

You can't. The Claude Desktop app decides when a Claude Code mod's theme sounds play, at a fixed set of moments, and a mod has no way to trigger one. Your mod only describes the sounds in the `sound` value it passes to `$.theme.set` (Claude Code v2.1.329 or later in the Code tab).

The background sound, called `ambience`, follows its own rule once the user has turned theme sound on. It plays while the session's window has focus. After 10 minutes with no input it pauses, and the next input resumes it. It also stays silent while a permission prompt or question is waiting and during dictation, a voice call, or a reply read aloud.